`".*weather.*"` is typical of the patterns sent to the regex tool search tool (`tool_search_tool_regex_20251119`) in the Claude API. On models that support tool search, such as `claude-opus-4-8` and `claude-sonnet-4-6`, Claude searches with broad patterns like this one and not with exact matches. Descriptions are among the fields searched, so adding common keywords to a tool's description improves the chance that a search discovers the tool.